**Q: I'm new to this. Do I have to install a C compiler before Anthropic Sandbox Runtime (srt) will work on my x86-64 Linux machine?**

No. The srt package includes pre-generated seccomp BPF filters (the system call filters used by its Linux isolation layer) for x86-64 and arm. A C compiler, either `gcc` or `clang`, and the seccomp library development files are optional. They are needed only on a different architecture, where pre-generated filters are not available. On such a machine, install them with the command for your distribution:

```bash
# Ubuntu/Debian
apt-get install gcc libseccomp-dev
# Fedora
dnf install gcc libseccomp-devel
# Arch
pacman -S gcc libseccomp
```

The required Linux dependencies are separate: `bubblewrap`, `socat` and `ripgrep`.